**Q: I like giving readers options. Will `/email-sequence` put several buttons in each email, or does it have a rule about that?**

It has a rule. The email-sequence skill in Anthropic's Marketing plugin, published in the knowledge-work-plugins GitHub repository, calls for one primary CTA (call to action) per email. That primary CTA is written out as two things: the button text and the destination it leads to.

A second ask is not ruled out entirely. The skill permits a secondary CTA, but only if it is appropriate for the stage of the sequence that the email belongs to. Without that justification, each email carries its single primary CTA.